**Claude Code message: MCP server timed out during sleep or a clock change**

```text
MCP server "<name>" connection timed out. Your computer went to sleep or its clock changed while connecting.
```

This message means two things happened together: a connection to an MCP (Model Context Protocol) server timed out, and Claude Code detected that the system clock jumped forward during the attempt. Sleep and a clock set forward are indistinguishable to Claude Code, which is why both causes are named. Versions before v2.1.307 showed a plain timeout message instead.